Small batches of used-car listings at a dealership group always go through its carefully tuned pricing agent. In the big overnight jobs covering hundreds of vehicles, that agent never shows up, although it is on the lead agent's list of helpers.

The cause is how Claude Managed Agents (beta) separates two mechanisms. The roster, `subagents.predefined_agents`, serves direct delegation only. A workflow run, the background job in which a program written by the agent runs many agents in phases, doesn't use the roster. To make an already created agent available to runs, list it under `workflows` (Python):

```python
multiagent={
    "type": "multiagent_20261001",
    "subagents": {"type": "enabled", "predefined_agents": [...]},  # pricing agent
    "workflows": {"type": "enabled", "predefined_agents": [...]},  # pricing agent again
}
```

The workflow list takes up to 20 agents, in the same entry forms as the roster. Amazon Bedrock doesn't accept this type.